**The `[1m]` model suffix**

`[1m]` is a suffix on model names and IDs in Claude Code. Version 2.1.311, released October 26, 2026, dropped the suffix and its label on models where the suffix has no effect. The removal was limited to those models, and Claude Code continued to accept the suffix after the change.